The Plugin Developer Toolkit (plugin-dev) emphasizes three things in its approach to building Claude Code plugins, according to its claude.com marketplace listing. The first is security-first development. The second is portable configurations, which use environment variables. The third is progressive disclosure patterns, which balance context efficiency with comprehensive guidance that is available when it is needed.